**XML-tagged output from the guided sublease summary**

The XML-tagged output of `guided_sublease_summary`, a Python function in the Claude Cookbook summarization guide, places each part of the summary in its own tag. The example run, on the default model `claude-sonnet-5-5`, returned blocks such as `<parties involved>`, `<property details>` and `<term and rent>`. Since each block opens and closes with its own tag, code can parse the blocks out individually and use one without the others. XML is the guide's choice and is not a requirement: it notes that JSON or any other format could serve in its place.